Coordinate rescaling code, which converts point or bounding-box coordinates between image sizes, has to use Claude Haiku 5.5's own limits after a migration. Claude Haiku 5.5 is on the high-resolution image tier, which downscales images above 2,576 pixels on the long edge or 4,784 visual tokens. Using any other limits can make the coordinates wrong, and no error signals the problem.

```text
Claude Haiku 5.5 long edge:      2,576 pixels
Claude Haiku 5.5 visual tokens:  4,784
```